Before a quarterly review, the head of a customer success team wants Claude's help deciding which accounts need attention first. He worries that any recommendation will be generic unless it reflects how his customers feel, which ones are at risk and how engaged they are. He asks what kind of information Claude could actually draw on.

Gainsight (Staircase AI), a plugin in the Claude marketplace, addresses his question. The live customer intelligence that it brings into Claude from Gainsight's Staircase AI includes customer sentiment, risk, engagement and insights. Three of those four items match his concerns directly.

The plugin's listing also states the purpose: it supplies this information "so every answer, insight, and recommendation is grounded in real customer context." That wording is the listing's own statement of its aim. He can add the plugin through the "Add to Claude" link on the listing.